`block.AsAny()` in the Anthropic Go SDK for the Claude API gives a response content block in a form that a type switch can match. With thinking enabled, `resp.Content` holds both reasoning and answer blocks. The `anthropic.ThinkingBlock` case exposes the reasoning as `b.Thinking`, and the `anthropic.TextBlock` case exposes the answer as `b.Text`.

```go
for _, block := range resp.Content {
    switch b := block.AsAny().(type) {
    case anthropic.ThinkingBlock:
        fmt.Println("[thinking]", b.Thinking)
    case anthropic.TextBlock:
        fmt.Println(b.Text)
    }
}
```